Priya is starting a TypeScript agent with the Claude Agent SDK and wants to control how it behaves, what it treats as its job, and how it phrases answers from the first message to the last. The setting for that is the system prompt, the initial instruction set that shapes Claude's behavior, capabilities and response style across a whole conversation.

The Agent SDK gives her three places to begin. Leaving `systemPrompt` unset (`system_prompt` in Python) yields a minimal default that covers tool calling. Choosing the `claude_code` preset gives her the same prompt the Claude Code CLI runs with, and she can add to it with `append`. Passing a custom string means the SDK sends only the text she wrote.

```typescript
options: {
  systemPrompt: { type: "preset", preset: "claude_code" }
}
```

Which one she picks depends on how closely her agent resembles Claude Code.